**Who handles a search query besides Anthropic**

An outside company is involved when a web search is run from the Claude Science desktop app, the standalone app that has since closed. That third-party search provider appears on Anthropic's list of subprocessors. Queries get to it by way of Anthropic: the app sends them to Anthropic's web search service, which uses the provider to run them.